Because they are the record of a real run, the outputs saved in the notebook `distill_documents_into_knowledge_wiki.ipynb` are meant to stay untouched when a change is committed to its folder. Regenerating them is ruled out, and so is editing them by hand to agree with later source changes. The restriction covers edits made for a commit; running the notebook for one's own use proceeds normally. This rule appears in `CLAUDE.md` for the knowledge-wiki quickstart in `anthropics/claude-quickstarts`.